The founder of a real-estate research service is drafting a budget. One feature has Claude search the web for market news and compute trends. Another has Claude run calculations on uploaded rent tables only. She wants to know what the sandbox time will cost.

Both features use the Claude API's code execution tool, which runs code in a container on Anthropic's infrastructure. Its price depends on how it is used. Code execution is free when used with the web search or web fetch tools, the server-side tools that search the web and retrieve page content. Otherwise it costs $0.05 per hour after 1,550 free hours per month per organization.

Her market-news feature falls in the free case. The rent-table feature draws on the organization's monthly allowance. If it used 2,000 hours in a month, 450 hours would be billable, for $22.50.